Index bases in Claude API citations, the numbers at which position counts start, depend on the citation format.

| Document type | Location unit | First position |
| --- | --- | --- |
| Plain text | Character indices | 0 |
| PDF | Page numbers | 1 |
| Custom content | Block indices | 0 |

PDF is the exception among the three. Its page numbers are 1-indexed, while the character indices of plain text and the block indices of custom content are both 0-indexed.